Whether input tokens read from the cache count against a workspace's per-minute limit on the Claude API depends on the limiter type chosen. To count all input tokens, cache reads among them, the type is `input_tokens_per_minute`. To exclude cache reads, which usually matches the type of the organization's input-token limit on current models, it is `input_tokens_per_minute_cache_aware`. Either name goes in the `type` field of a `limits` item sent to the beta Set Workspace Rate Limits endpoint.